**I just upgraded the MCP Inspector package with npm, and now mcpdo reports `daemon_version_mismatch`. Did the install break?**

The error points at the daemon rather than the install. `mcpdo`, the experimental connection client in `@modelcontextprotocol/inspector`, compares releases with `mcpdod`, the background daemon that holds its connections, and refuses a daemon from another release of the package. A daemon started before your upgrade is still running the earlier release. Stop it:

```bash
mcpdo daemon stop
```

The next command starts a fresh daemon. Stopping closes every open connection, so connect to your servers again afterward. If the error is `daemon_unverified` instead, `daemon stop` can't reach the old daemon, and you end it with `pkill mcpdod` (Task Manager on Windows).